Not every organization on Claude Platform on AWS takes the same first step toward this beta. One that already received access from its Anthropic account team doesn't need to go through accepting the terms. One still lacking Anthropic's approval submits an application before anything else, which is where the Verification Portal points you when the card reads **Apply**. The difference exists because Enterprise Frontier Safeguards (EFS) is limited to eligible organizations.